A consulting firm on Claude Enterprise, without HIPAA readiness enabled, has three requests waiting for one developer. The training team wants finished Claude courses to appear in the firm's learning management system. The operations lead wants completions broken down by department, using the firm's own department list. An internal newsletter wants to congratulate people who earn a badge.

All three fit the Admin API's enrollments endpoint for Claude Academy, Anthropic's course site. An enrollment is one member's record in one course, and the endpoint lists them, so the developer can feed completed courses to the learning system, match them with the department list, and pick out badge earners.

A fourth request comes from a director who only wants to look at the organization's report. She needs no code for that. The developer points her to **Org reports** in Claude Academy.